**Why an enabled plugin's server may not be connected at startup**

A new Claude Code session normally connects the Model Context Protocol (MCP) servers of every enabled plugin without any action from the user. When one of them is not connected, the transport suggests the reason. For a stdio server, a connection failure within the previous 15 minutes causes Claude Code to skip the attempt. For a remote server over HTTP or SSE that was used earlier, the `/mcp` list can show a different state in place of a connection, labeled `cached`.